**Q: We run our own search over an internal knowledge base. I thought Claude's web-style citations only worked with its web search tool. Are we out of luck?**

You aren't. Claude Platform has a feature named search results, built for this case. Search results are content blocks that hold the results from your own search system. Each one carries a source and a title. When you pass your knowledge base hits in these blocks, Claude can cite them the same way it cites web search results. Your system still does the searching, and the blocks are the format in which you hand its findings to Claude.